**Q: I set up Anthropic's permissions for my AWS key on the IAM side and left the key policy untouched. Everything looks allowed to me, so why does Claude still reject the key?**

The untouched key policy is the reason. For customer-managed encryption keys (CMEK) on AWS KMS, Anthropic's role needs access in the key policy itself, meaning the policy attached directly to the KMS key. Access granted through IAM instead of the key policy is a known cause of failed verification.

Print the policy to see whether Anthropic's role appears in it:

```bash
aws kms get-key-policy \
  --region <REGION> \
  --key-id <KEY_ARN> \
  --policy-name default
```

If the role has no access there, add it to the key policy and verify again.